**Q: Datadog API returns 400 on my POST. What do I check?**

Look at the envelope. The Datadog API reference in the `datadog-api` skill of Anthropic's claude-tag-plugins repository says that on a `400` you should check whether the request is missing the JSON:API envelope or including it where it does not belong. The envelope is the outer `{"data": ...}` wrapper.

The mistake can run either way, because v2 endpoints differ. Collection endpoints (incidents, users, downtime, notebooks, spans) wrap the payload, while v2 logs and events search take a flat body:

```
{"data": {"type": "...", "attributes": {...}}}   # wrapped
{"filter": ..., "page": ...}                     # flat
```

Compare your body with the shape that your endpoint expects.